Attaching a file to a Gmail email or draft, or uploading one to Google Drive, is something Claude can do in Claude Desktop 20.10192.0 or later when the app is deployed on third-party inference. An administrator turns this on with one setting and should know its scope first, since the same switch permits Claude to send files to the organization's other managed MCP servers too. The step is setting `mcpFileUploadsEnabled` to `true`.